After moving a foundation onto its own Amazon S3 bucket, the developer of a grant-writing assistant updated the web app and forgot a background job that drafts reports overnight. The job still uses the shared workspace, and it never failed, so nobody noticed.

No failure is to be expected here. With Enterprise Frontier Safeguards (EFS) on Claude Platform, a customer who holds their own bucket gets a linked workspace, meaning one tied to their user profile. A workspace without that link also takes the customer's requests. It then applies its own key, its own bucket, and its own retention settings to the data, so the foundation's setup plays no part.

The developer should move the overnight job, and any other path that carries this customer's traffic, to the linked workspace, and include the foundation's user profile ID on every request.